Finding out why a plugin failed to load in a Claude Agent SDK session starts with the init message rather than with the file system. The symptom is a plugin that was configured but doesn't show up in that message's `plugins` list. The same init message reports the cause in its `plugin_errors` field, which is the first place to look before inspecting the path, the manifest, permissions, or whether the directory exists.